**Why MCP event authors usually don't declare delivery modes**

By default, the author of a Model Context Protocol (MCP) server does not state whether an event type offers poll, push or webhook. SEP-3415 (Events Extension, 2026-10-05) suggests, in non-normative guidance, that the SDK infer this from configuration and transport. A streaming transport (Streamable HTTP or stdio) makes push available, and setting `webhook_ttl` makes webhook available. The SDK SHOULD enable poll unless the author opts out, serving it from the check function or, lacking one, from the emit-fed ring buffer. After subtracting explicitly disabled modes, the result is advertised as the `delivery` array of `events/list`.